Fatima, a help desk analyst, is writing a note on what healthy traffic looks like when someone logs in to Claude for Outlook with a Claude account and opens their mail. Her recording shows no visit to the callback page that she saw in other sign-in flows.

That absence is expected. In a network capture of the Claude Office add-in, a Claude account sign-in produces requests from the add-in frame to two endpoints:

```
claude.ai/v1/oauth/device_authorization
claude.ai/v1/oauth/token
```

No request goes to `pivot.claude.ai/auth/callback`, because this sign-in uses no redirect.

For the mailbox half of her note, Microsoft Graph calls go directly to `graph.microsoft.com`. They carry a bearer token that `login.microsoftonline.com` issued and that never transits an Anthropic domain.